A sales operations lead used to read every report her six colleagues produced with AI. Now all six build their own workflows, and she can no longer keep up with the reading. Kate Hostetler, Senior Product Marketing Manager at Miro, described the same problem in Anthropic's Q&A on Claude Cowork, the product that lets Claude complete tasks autonomously for non-technical knowledge work. Once a whole team is building, she said, "you can't personally check every output," so standards can't live in one person's head or in a review step at the end. They have to live in the skills themselves, the shared pieces that colleagues build and run in Cowork. That way the standards travel with the work no matter who runs it. Hostetler said her team's shared skills "have become a critical piece of team infrastructure."